**Reading a week of Slack by subject**

After a week away, a summary sorted by subject lets you review each topic in turn. Asking for that arrangement takes one Slack message: `@Claude summarize what I missed last week, grouped by topic.` The request goes to Claude Tag as a one-off catch-up prompt, and Claude builds the topic-by-topic recap from the Slack history of the channel it is in.